**A regex filter that misses titles containing the word**

A title with `hotfix` plus other words around it won't match the pattern `hotfix`, which accepts only that exact text and nothing more. Wrapping the word as `.*hotfix.*` fixes this, and switching to the `contains` operator gives a plain substring match with no regex syntax at all. The cause is that `matches regex` compares against the entire field value in the pull request filters of a Claude Code cloud scheduled task's GitHub trigger, a research preview feature once named routines.